**Q: How does Anthropic's retail AI matrix grade customer data and channel integration?**

They are two separate dimensions in Anthropic's Enterprise AI Transformation Guide for Retail, each scored from 1 to 6.

Customer data infrastructure scores 1-2 when data is fragmented across POS (point-of-sale), e-commerce and loyalty systems with no unified view. It scores 3-4 with an implemented CDP (customer data platform) and basic segmentation, and 5-6 with real-time unified profiles and automated privacy controls.

Omnichannel integration scores 1-2 when channels operate independently, 3-4 when inventory visibility is shared and some data flows between channels, and 5-6 when customers get a seamless experience across all touchpoints.